**A skill's Office Agent activity in the Claude Analytics API**

Office Agent activity for one skill on one day appears in the Claude API's organization Analytics group at two levels of detail. The figures within one Office product are held in an `AnalyticsSkillOfficeProductMetrics` object. The view of the same skill and day that is broken out by Office product has the shorter name, `AnalyticsSkillOfficeMetrics`.